**Which purpose, protection level and location for an EFS key in Cloud KMS?**

*Platform on Claude models on Google Cloud. Just need the flags.*

For Enterprise Frontier Safeguards (EFS, in beta, which Google Cloud calls Preview), create the key with `--purpose=encryption` and `--protection-level=hsm`. Pick whichever `LOCATION` suits your data residency rules, and use it for both the key ring and the key:

```bash
gcloud kms keyrings create KEY_RING \
  --project=KEY_PROJECT_ID --location=LOCATION

gcloud kms keys create KEY \
  --project=KEY_PROJECT_ID --keyring=KEY_RING --location=LOCATION \
  --purpose=encryption --protection-level=hsm
```

You don't need a key for every EFS region. A region is a group of endpoints (`us`, `eu` or `global`), and a single key can serve several of them. Using your own key is optional, and disabling it later stops end customers' requests.